# How to write a deployment skill that only you can start in Claude Code

A deployment is task content: step-by-step instructions for a specific action, in the same family as commits and code generation. You will often want to launch such an action yourself with `/skill-name` rather than have Claude choose the moment. These steps build a skill that works that way.

1. **Name and describe it.** In the YAML frontmatter at the top of `SKILL.md`, set `name: deploy` and `description: Deploy the application to production`.
2. **Block automatic triggering.** Claude uses skills when they are relevant. Adding `disable-model-invocation: true` prevents Claude from triggering this one automatically, and you can still type `/deploy`.
3. **Give it its own context.** The line `context: fork` makes the skill run in its own subagent context.
4. **List the steps.** Below the closing `---`, write the procedure as a numbered Markdown list.

Save the result as `.claude/skills/deploy/SKILL.md`:

```yaml
---
name: deploy
description: Deploy the application to production
context: fork
disable-model-invocation: true
---

Deploy the application:
1. Run the test suite
2. Build the application
3. Push to the deployment target
```

The two behavior fields do separate jobs. One governs who can trigger the skill, and the other governs where the skill runs. Typing `/deploy` now hands Claude three instructions in order: test, build, then push to the deployment target.